**Blocking a connector tool or requiring approval every time**

An administrator who adds a connector in Claude for Government can decide, tool by tool, whether Claude Desktop blocks it or asks the user on every use. Off means blocked. On means an approval for each call with no lasting approval available, except that a tool carrying the **Widget tool** badge is handled as unlisted while on. Members cannot change either state, because their controls are locked. These switches live under the connector's **Tool policy**.